`redacted_thinking` blocks skip the gradual build-up that `thinking` blocks go through in a Claude API stream. A `thinking` block opens empty and fills in through `thinking_delta` events and one `signature_delta`. A `redacted_thinking` block, which holds encrypted data for reasoning that was redacted for safety, is delivered whole in its `content_block_start` event. An estimated token count can still come after that event.